**Q: I've wrapped up a trademark enforcement matter. If I close it in the ip-legal plugin, my understanding is that the files are archived and kept, not wiped. Correct?**

Correct. In the matter-workspace skill of the ip-legal plugin in Anthropic's claude-for-legal repository, `/ip-legal:matter-workspace close <slug>` archives a matter and never deletes it. The skill tells Claude to move the folder `matters/<slug>/` to `matters/_archived/<slug>/` and to log the close date in the matter's `history.md`, its dated event log. Both paths sit under `~/.claude/plugins/config/claude-for-legal/ip-legal/`. A closed matter remains readable for retention and conflicts purposes, but it is not active.